Customer-managed encryption keys (CMEK) are turned on for an organization by its Anthropic account team. Until that happens, the Claude Console doesn't show the **Encryption keys** section on the Data retention page, even with **Organization** selected from the dropdown menu at the top. An organization that wants the feature enabled goes through the account team.